Overnight, a platform engineer's transcript export started producing empty turns. Dario's organization encrypts its content with a key that it manages itself, and he has spent the morning hunting for a bug in his parser.

The messages themselves point elsewhere. His job calls the Compliance API endpoint `GET /v1/compliance/apps/sessions/local/{local_session_id}/messages` to read each local session's transcript, and the empty turns share the same `provenance` value:

```json
{"type": "content_unavailable", "reason": "cmek_key_revoked"}
```

A `provenance.type` of `content_unavailable` means the turn's content cannot be returned, so the `content` array is empty. The reason `cmek_key_revoked` means the content is encrypted under the organization's customer-managed key and that key is unavailable. Dario's parser is reading the response correctly. His export should record the reason beside each affected turn, and his investigation belongs with the availability of the customer-managed key.